**I'm new to administering Claude Desktop on third-party (3P). We'd like our default model to begin at a different effort level than it does now. Is there a setting, and will it change the other models too?**

Set `defaultModelEffort`. It chooses the effort level (how much thinking goes into each response) that the default model starts at, in place of Anthropic's recommended level. With an `inferenceModels` list, the default model is the first entry. No other model is affected: each keeps its recommended level.

Two cases adjust your value. If you set a level that the default model doesn't offer, or a level above the `maxEffort` cap on its entry, the default model starts at the nearest lower level that it offers.